**Q: We have backend engineers, designers and a couple of architects. What would each group build with artifacts in Claude Code?**

Anthropic offers an idea for each group, using artifacts, the shareable web pages that Claude Code generates from a session. Software engineers can ask for a PR or bug walkthrough that reviewers can follow, pulled from the diff and the code around it. Designers and frontend engineers can request several UX directions for a screen, each built from the team's real components so that the chosen one is shippable. Anthropic's sample prompt is: "Give me an artifact with 5 UX variations of this signup form, built from our component library." Staff engineers and architects can get a map of how a service fits together, drawn from the real import graph instead of a whiteboard.